An engineering manager is estimating what her team must learn to run an agent that turns GitHub issues into deployed apps. She knows it uses the Claude Agent SDK and wants the rest of the toolkit.

The archived riv2025-long-horizon-coding-agent-demo repository lists several critical packages besides `claude-agent-sdk`. For the AWS Bedrock AgentCore runtime, which hosts the agent's container, it uses the latest `bedrock-agentcore`, including `BedrockAgentCoreApp` and `PingStatus`. All AWS API calls, covering CloudWatch, SSM, Secrets Manager and CloudFormation, go through `boto3` at `>=1.28.0`. GitHub issues, labels, comments and reactions are handled with `PyGithub` at `>=2.8.1`.

One more tool comes from npm. The Dockerfile installs `aws-cdk`, the CDK command-line tool, globally, and the agent uses it for infrastructure tests with `cdk synth/test`.